If a Spring Security app rejects ID tokens from the Sign in with Claude beta because it expects RS256 while Anthropic signed them with ES256, the expected algorithm is what has to change. In Spring Security's OAuth 2.0 login, that is done by configuring a resolver, which should return ES256 as the algorithm to expect.